At the end of an analysis that involved running code, Claude can automatically test its answer, figures, and files against the code and output that produced them, then attempt to repair serious mistakes, sometimes by rerunning code. Claude Science names this behavior auto-review and leaves it off by default. It has a cost: reviews and the fixes after them all count toward usage, which depletes usage faster, usage credits included.